Eager to tidy up, the Owner at a pottery supply shop asks whether the old signing authority can be switched off now that the installer has finished. The developer has one test to run before answering.

After setup reruns in a Claude Enterprise MCP tunnel's certificate authority (CA) replacement, check that the stored CA signed the stored server certificate. On Docker Compose:

```bash
sudo openssl verify -no-CApath -no-CAstore -CAfile data/ca.crt data/tls.crt
```

On Helm, the same `openssl verify` check runs on `ca.crt` and `tls.crt` decoded from the `mcp-tunnel` Secret.

Only a printed `OK` allows the developer to continue and serve the new certificate. With any other result, nothing gets revoked. Revoking a CA makes requests fail immediately on any install still using it, until an Owner adds it again or it's replaced. Even after `OK`, revocation waits for a changed CA fingerprint and a passing tool call test.